To check which request headers an OpenTelemetry destination has registered in the Anthropic Terraform provider, read `header_names` on `anthropic_beta_telemetry_destination`. Only the names come back, since the values are write-only and never returned. Five other attributes of this resource are also read-only: the unique `id`, which looks like `tdst_...`, the two timestamps `created_at` and `updated_at`, the delivery results in `delivery_health`, and `state`. Together with `header_names` they make six.